When a user requests Westlaw Deep Research without naming a jurisdiction, Claude's instruction is to ask which one or ones should apply. Where jurisdictions are named, as many as three can be used. The legal question itself is to be drawn out of the request and stated in clear, natural language. Together these make up query framing, the first step in the CoCounsel Legal plugin's `cocounsel-legal:deep-research` skill.